**Q: Every time we publish, I end up chasing colleagues to like or share the post. Is there a way to line that up in advance using Claude and Ordinal?**

There is. The Ordinal connector's listing in the Claude marketplace calls this team engagement: Claude can schedule likes, comments and reposts from teammates' profiles for when a post goes live. Ordinal is a LinkedIn-first social media platform for B2B teams, and Claude sets this up inside an Ordinal workspace that you already have access to. Two of the connector's tools carry the word "engagements" in their names, `ordinal_list_engagements` and `ordinal_manage_engagements`.